`supplier-quote-request`, a Claude for Manufacturing skill, reads every bid returned by a supplier into one common form, the supplier-bid shape, and lists each field the supplier did not supply. It then computes a comparison per quantity break in code, with source references. A recommendation with reasons follows. The buyer makes the decision, and the skill records who decided and when.